Two features of a codebase-migration tool share one Claude client. Quick lookups wait for a complete reply, while migration plans are streamed, arriving piece by piece. The team wants a plan's stream to survive a long silence without touching the limit on lookups.

In the Anthropic Python SDK, a stream that has started fails by default once 5 minutes pass with no data. To change that, pass `timeout` to `with_options()` on the streaming request itself. A number sets a new limit in seconds, and `None` removes the limit.

```python
from anthropic import Anthropic

client = Anthropic()

stream = client.with_options(timeout=None).messages.create(
    max_tokens=1024,
    messages=[{"role": "user", "content": "Plan the migration of the billing module."}],
    model="claude-opus-5-6",
    stream=True,
)
```

Setting `timeout` in the `Anthropic(...)` constructor is the wrong fit here, because a client-level value also changes the limit for non-streaming requests, which include the lookups.